`assessment.get("explanation")` is how both of Anthropic's Python moderation functions for the Claude API read the reason behind a verdict. Here `assessment` is Claude's parsed JSON reply, and `.get` suits `explanation` because the prompts mark that field as optional. The verdict fields, by contrast, are indexed directly:

```python
# moderate_message
contains_violation = assessment["violation"]
explanation = assessment.get("explanation") if contains_violation else None

# assess_risk_level
risk_level = assessment["risk_level"]
explanation = assessment.get("explanation")
```